The first version of an app that Claude builds does not have to be the last. If the styling needs adjusting, the content should grow, or the categories ought to work differently, the person simply continues the conversation in which Claude made the app and says what to change. These later messages are follow-up prompts, and they cover refining existing parts, expanding the tool and exploring new directions for it.